A researcher hoping to install Anthropic's standalone science program will find that this route is gone, because that separate desktop app has closed. The offering moved inside Claude, where it is something a person switches on. The name of what they switch on is Claude Science, the same name that the closed Claude Science desktop app carried.